The Claude Cookbooks `add-registry` command, which adds a notebook to `registry.yaml`, has an author check as its second step. It instructs Claude to ask the user for the GitHub username of the notebook's author, read `authors.yaml`, and see whether that username is present as a key. If the author does not exist there, Claude is to ask the user for the author's details and add them to `authors.yaml`.